An Extensions Track SEP is the type of Specification Enhancement Proposal that covers a protocol extension in the Model Context Protocol (MCP) project. It receives the same review and acceptance as a Standards Track SEP, the type used for new protocol features. Acceptance advances the extension through its lifecycle: the first accepted Extensions Track SEP moves the extension to Beta, and a second one moves it to Stable.